**Q: Say a mod starts a program with `$.process.run`, and that program then opens a denied file. `hipaa-default` stops it at that point, yes?**

A: It does not. For a mod's file and process calls under Claude Code's `hipaa-default` mod, a content rule, meaning a deny such as `Bash(rm *)`, holds only a command's plain form. Neither a content rule nor a file rule holds what a program does once it runs. `PowerShell` rules work differently again: such a rule is not matched against the call. Instead it makes a process unreadable where the program is PowerShell or where there is no Bash.